# Worked example: a test run on Windows with the Claude Code VS Code extension

Priya works on Windows with the Claude Code extension for VS Code. A test fails in her Command Prompt terminal, and she asks Claude in the chat panel about the command she just ran.

**Step 1: Claude can't see the command.** Claude relies on VS Code's shell integration to look up terminal commands, and Command Prompt doesn't offer it. Moving to Windows PowerShell under its default execution policy wouldn't help, because shell integration is missing there as well. Priya includes the output with `@terminal` instead.

**Step 2: Claude runs a command.** About two seconds later, a **Run in background** action appears under the command. The timing differs for a subagent, meaning an agent that Claude spawns. When Claude spawns one from the main conversation and waits for it, the action is there the moment the wait begins.

**Step 3: a subagent spawns its own subagent.** Priya finds no **Run in background** action under the second one. She opens the agent map, which shows what each subagent branches from, and sees that it branches from another subagent. That makes it a nested subagent, and the action is offered only for subagents spawned by the main agent.

**Step 4: she ends it early.** Priya clicks the nested subagent's row in the map and then **Stop agent** on its card. The subagent that had been waiting for it continues.